A teacher considering a new use of AI may be unable to tell whether it is ethical. One option is simply to pause. Others are talking it over with a colleague, checking what district guidance says, or piloting the use cautiously. These four responses are the examples supplied in the ethics lesson of Claude Academy's AI Fluency for K-12 Educators course, where educators write down in advance how they will act in such moments of uncertainty.